Muralidhar Krishnaprasad, Salesforce's President and CTO, and Richard Pack, a Distinguished Architect at Salesforce, covered three topics about their engineering practice on Office Hours with Boris Cherny, a claude.com series. They explained how thousands of Salesforce engineers now run teams of agents with Claude Code, why the company scores “effective output” over lines of code, and how guardrails let them ship faster with fewer bugs.